**Keeping rejected experiments out of the code**

Many of the latency settings tried on a Claude API workload will not be chosen, and none of those becomes an edit: trial settings live behind a flag or in the test runner until the eval work is over. The changes of the result that the user picks are then applied singly and left uncommitted, or saved as one patch file per change if the user is absent. Committing waits for the user's word. A measured latency search handles settings this way from start to hand-over.